**Seeing which plugins, skills and commands a session loaded**

*We maintain Claude Agent SDK code in both TypeScript and Python. Where does each SDK report what a session picked up?*

Both report it in the system init message, but they expose the fields differently. TypeScript puts them directly on the message:

```typescript
if (message.type === "system" && message.subtype === "init") {
  console.log(message.plugins, message.skills, message.slash_commands);
}
```

Python delivers a `SystemMessage`, imported from `claude_agent_sdk`, and keeps the values in `message.data`:

```python
if isinstance(message, SystemMessage) and message.subtype == "init":
    print(message.data.get('plugins'))
    print(message.data.get('skills'))
    print(message.data.get('slash_commands'))
```

Each check goes inside the loop over the messages from `query()`. The three names are the same in both languages: `plugins`, `skills` and `slash_commands`. Plugin skills and commands carry the plugin name as a prefix, such as `my-plugin:greet`, and skills appear in the commands list as well.